**Sequence of Events: From Suspension to Archive**

The steps below follow the example text in Sections 10.1.2 and 10.1.3 of FDA-Clinical-Protocol-Template.md, the protocol template bundled with the clinical-trial-protocol skill in Anthropic's anthropics/healthcare repository. Example text is a guide that authors customize to their own trial.

1. **While the study runs.** Each clinical site securely stores participants' contact information for internal use. Research data goes to the Data Coordinating Center named in the protocol, without contact or identifying information, labeled by a unique study identification number. The data entry and study management systems are secured and password protected.

2. **A cause arises.** Suspension or premature termination needs sufficient reasonable cause. Circumstances include, but are not limited to, a determination of futility, a primary endpoint that has been met, efficacy that would warrant stopping, risk to participants that is unexpected, significant or unacceptable, insufficient compliance with protocol requirements, and data that are not sufficiently complete and/or evaluable.

3. **Notice is given.** The suspending or terminating party provides written notification documenting the reason. The recipients are a placeholder for the author to complete, with these suggestions: study participants, investigator, funding agency, the Investigational New Drug (IND) or Investigational Device Exemption (IDE) sponsor, and regulatory authorities. Participants are contacted, as applicable, about changes to the study visit schedule.

4. **The study may resume.** This can happen once concerns about safety, protocol compliance and data quality are addressed and satisfy the sponsor, the Institutional Review Board (IRB) and/or the Food and Drug Administration (FDA).

5. **At the end of the study.** All study databases are de-identified and archived at the Data Coordinating Center. Records remain in a secure location for as long as the reviewing IRB, institutional policies or sponsor requirements dictate.